Players of a text adventure game chat with a Claude-driven narrator for hours. The game server is written in Go, and its developer trims the growing history by hand. Hearing that the Claude API can manage long history, she looks for a setting on `anthropic.MessageNewParams` and her usual `client.Messages.New` call.

The features she wants are context editing and compaction, and both are beta. In the Anthropic Go SDK they are used through `client.Beta.Messages.New`, which takes `anthropic.BetaMessageNewParams`. Its `ContextManagement` field is an `anthropic.BetaContextManagementConfigParam`, and that struct's `Edits` field is a `[]anthropic.BetaContextManagementConfigEditUnionParam` listing the edits to apply. This request uses compaction, which produces a summary block:

```go
params := anthropic.BetaMessageNewParams{
    Model:     "claude-opus-5-6",
    MaxTokens: 16000,
    Betas:     []anthropic.AnthropicBeta{"compact-2026-01-12"},
    ContextManagement: anthropic.BetaContextManagementConfigParam{
        Edits: []anthropic.BetaContextManagementConfigEditUnionParam{
            {OfCompact20260112: &anthropic.BetaCompact20260112EditParam{}},
        },
    },
    Messages: history, // []anthropic.BetaMessageParam
}
resp, err := client.Beta.Messages.New(ctx, params)
```

The history must use the beta message type as well.